**Questions a developer might ask about the GrowSurf plugin for Claude**

*What is it?*
It is a plugin found in the Claude marketplace. With it, a user builds GrowSurf referral and affiliate programs and manages them by working with Claude.

*Does it help with putting a program on a site or in an app?*
The marketplace listing says that users can get installation guidance, and it names web, iOS, and Android as the platforms covered.

*Which tools deal with snippets?*
Three of the listed tools have "snippet" in their names: `growsurf_api_library_snippets`, `growsurf_client_snippets` and `growsurf_embeddable_element_snippet`. Going by those names, they relate to API libraries, client code and embeddable elements respectively.

*Is there a tool for screenshots?*
Yes. The list includes `growsurf_capture_referral_flow_screenshots`, whose name refers to capturing screenshots of a referral flow.

*Has Anthropic verified that these tools work?*
No. The GrowSurf page in the Claude marketplace states: "Only use plugins from developers you trust. Anthropic does not control which tools developers make available and cannot verify that they will work as intended or that they won’t change."

*Could the tools be different later?*
They could. Because Anthropic cannot verify that a developer's tools won't change, the names given here describe what the listing shows and are not a promise about future versions.